The code execution tool is what web fetch dynamic filtering runs on in the Claude API. Dynamic filtering means that Claude writes and runs code to narrow fetched content before it enters context; it comes with `web_fetch_20260209` and later versions, on Claude 4.6 and later models and Claude Mythos Preview. The API enables code execution automatically for such a request, so the `tools` array needs no code execution entry. In the Python SDK, this single entry is sufficient:

```python
tools=[{"type": "web_fetch_20260318", "name": "web_fetch"}]
```